`stream.text_stream` in the Anthropic Python SDK yields the text of a Claude Messages API response as it arrives. The `stream` object comes from a `with` block around `client.messages.stream()`. This request sends "Hello" to `claude-opus-5-6` with `max_tokens` set to 256 and prints each piece of text with no newline added:

```python
import anthropic

client = anthropic.Anthropic()

with client.messages.stream(
    model="claude-opus-5-6",
    messages=[{"role": "user", "content": "Hello"}],
    max_tokens=256,
) as stream:
    for text in stream.text_stream:
        print(text, end="", flush=True)
```